# Decision Guide: Does a Claude Security GitHub Action Run Need Fixing?

Use these questions when a run of Anthropic's Claude Security GitHub Action looks wrong. Start with the run's error annotations, the job summary and the failed step's log.

**Is it the `.git/config` warning?** The message `The session changed files that later steps trust, so they were restored: .git/config` appears on each scan. Do nothing.

**Was the run short, after someone edited a pull request's title or description?** If its summary links a review, the run only repeats that verdict, and nothing needs doing.

**Did the scan fail within seconds of starting?** Confirm that the account serves the models. On Microsoft Foundry, confirm that they are deployed in the resource named by the input `foundry_resource`.

**Are there TLS errors from your own certificate authority?** With `sudo`, copy the authority's file to `/usr/local/share/ca-certificates/` as a `.crt` file, then run `update-ca-certificates`.

**Do the annotations, summary and log give no reason at all?** Add a last step under `if: always()` that uploads the session's record, `${{ runner.temp }}/claude-execution-output.json`, as an artifact. Do this, or turn on step debug logging, only in a private test repository. The record can contain a credential from your code, so do not print it, and delete it once you have used it.